Exporting only the events you care about from a Claude Managed Agents (beta) session takes no script. A Developer or Admin can apply a filter in the Claude Console session viewer and then either copy the events or download them in JSON form. The place to do so is the transcript, the view organized by model request where the agent's thinking, its tool calls with inputs and results, and streaming message text all appear.